**Q: Cache writes spiked twice in one agent session: once when we bumped effort and once when we registered another tool. Coincidence?**

No, both changes break prompt caching. Changing the top-level effort setting or adding a tool in the middle of a cached session forces already cached tokens to be written again.

Anthropic saw the same two spikes in its August 24, 2026 triage-agent test on Claude Sonnet 5 with the 5-minute cache. Sessions started at low effort and made the two changes at requests 12 and 17. The switch to the default effort rewrote 39,000 cached tokens, and the added tool rewrote 60,000. Across the session, cache reads made up 85% of prompt tokens, compared with 91% in sessions that made no changes.